# Welcome note: working with our Claude API resources in Git

Nobody on this team builds agents by hand. Our agents, environments, skills, memory stores, deployments, and vaults are files in the repository, and the `ant` CLI command `ant apply` creates and updates the matching Claude API resources from them. A change to an agent's prompt therefore goes through pull request review like any code change. Check that your CLI is version 1.30.0 or later, because `ant apply` needs it.

**Your routine for a change**

1. Write a file for a new resource, or edit the file of an existing one.
2. From the repository root, preview the result:

   ```bash
   ant apply . --dry-run
   ```

   With `--dry-run`, the command prints the detailed plan and exits with nothing changed. You see the fields of every new resource and a field-by-field diff for every update.
3. Run it for real and approve the plan:

   ```bash
   ant apply .
   ```

   The `.` covers the whole project directory. Afterwards the lockfile, `claude-lock.json`, has an entry for each file in the project.
4. Commit `claude-lock.json` together with the files you touched.

**Why step 4 matters**

The lockfile records which resource each file created. The next run, whether it happens on your laptop or in CI, reads it to find those resources and update them. That is why an edited file shows up in the plan as an update and not as a second create.

**If you start a new repository**

The first `ant apply` writes `claude-lock.json` into whatever directory you are in when you run it. Change to the repository root before that first run.